**Q: I'm new to this. Console's configured, Claude Desktop is updated, the old profile is gone. What do our users actually have to do? A few of them set things up inside the app, with no MDM.**

The final step of moving to the Enterprise Admin Console belongs to your users. Each one signs in to Claude with their work email address and then restarts Claude Desktop.

For devices that were configured in the app, the user signs out and picks the Anthropic sign-in option. If automatic import is on, tell people beforehand what to expect, since the app will copy their earlier work on the device so it appears under your organization.